Every shade that a paint retailer sells, several hundred in all, sits in one allowed-values list in the ordering function of its Claude API color consultant. Now and then an order arrives for a plausible-sounding shade that the store doesn't carry.

That list is an enum in the tool's schema, and an enum that is too large is a likely cause when Claude sends values outside it. Two fixes apply. The first is to shrink the enum, so that the parameter has fewer options. The second is to add `input_examples` to the tool definition, with examples that show valid choices. Size is not the only suspect: missing strict mode is the other likely cause of out-of-enum values, and `strict: true` can be added only if the schema is in strict mode's supported subset.